**Any data retention requirement I should know about before adopting Claude Fable 5.2?**

Yes. Claude Fable 5.2 requires 30-day data retention, and the same requirement applies to Claude Mythos 5.2. Neither model is available under legacy zero data retention, known as Legacy ZDR, unless Anthropic expressly authorizes it. An existing Legacy ZDR arrangement therefore doesn't extend to these two models on its own. Both are also classed as Covered Models, which Anthropic describes at https://support.claude.com/en/articles/15425695. Plan on the 30-day period for either model unless you have that express authorization from Anthropic.